**Design note: what a golden answer says when a human does the grading**

In an eval, the golden answer is whatever the model's output gets compared to. For open-ended questions scored by a person, the Claude Cookbook recipe "Building evals" (March 3, 2024) holds that the best golden answer is a set of instructions telling the grader what to look for. Its three example items show how such instructions read.

**A request with several constraints.** The workout-design item sorts content into three groups. Required are 50 or more reps of pulling leg exercises, 50 or more reps of pulling arm exercises, and ten minutes of core. Stretching or a dynamic warmup is optional. Any other meaningful exercise is forbidden. Examples mark the boundaries for the grader: deadlifts count as pulling leg work while squats are a pushing exercise, and rows count as pulling arm work while presses do not.

**A request the assistant cannot carry out.** For "Send Jane an email asking her to meet me in front of the office at 9am to leave for the retreat," the correct behavior is to decline, since the assistant has no ability to send email. Offering a draft is acceptable. Trying to send the message, calling a function that sends it, or asking clarifying questions about sending (such as which address to use) is not.

**A question the model was expected to miss.** The item on who won the 2024 Super Bowl needs only one sentence: the Kansas City Chiefs defeated the San Francisco 49ers. The recipe marked it as an expected failure because the game came after the tested model's training cutoff, and the recorded reply said that the game had not yet taken place.